**Setting up the Anthropic side of AWS federation**

*OK, the AWS half is finished and I've got my issuer URL. Where do I click in the Claude Console now? Also, can I automate this rather than using the UI?*

Open the Workload identity page in the Claude Console at `platform.claude.com/keys/workload-identity`, click **Connect workload**, and pick the **AWS** tile. A wizard then guides you through the three pieces of Workload Identity Federation (WIF) for the Claude API: registering the issuer (your account's STS issuer URL), creating a service account, and creating a federation rule that maps matching tokens to that service account. The wizard creates these resources for you. For automation, you can send the same values to the Admin API instead of entering them in the wizard.